**Q: If my ask callback in the Anthropic Sandbox Runtime returns `{ allow: true, reason: '...' }`, that lets the connection through with a note attached, yes?**

A: No, it denies the connection, and the reason is not reported. The ask callback is the optional second argument to `SandboxManager.initialize`, consulted for hosts that no rule decided, and only the exact value `true` allows. Resolving to `false` denies, with the generic reason `user denied` in the violation line. The one object form with meaning is `{ allow: false, reason: '...' }`, which denies with your reason. Every other answer, truthy or not, denies with the generic reason. This strict reading starts with the first Anthropic Sandbox Runtime release after 0.0.79; earlier releases allowed on any truthy answer.